# Handover memo: our news digest now runs on Claude Managed Agents

The digest service used to call the web search server tool of the Messages API. It now uses the `web_search` tool in the Managed Agents toolset. Here is what the next maintainer needs to know.

**The filter moved.** We used to attach `allowed_domains` to every request. The field has the same name now, as does `blocked_domains`, but it is set once on the agent:

```json
{
  "type": "agent_toolset_20260401",
  "default_config": { "permission_policy": { "type": "auto" } },
  "configs": [
    { "type": "web_search", "name": "web_search", "enabled": true,
      "allowed_domains": ["example.com", "news.example.org"] },
    { "type": "web_fetch", "name": "web_fetch", "enabled": false }
  ]
}
```

**Settings with no counterpart.** The Managed Agents web tools have no `max_uses`, `citations` or `cache_control`. Each domain list holds at most 64 entries, and if `web_fetch` is enabled later, its domains cannot include a path.

**Reading the list.** `example.com` admits that host and all its subdomains, `www.example.com` among them. Writing `*.example.com` adds nothing and is rejected. The entry `news.example.org` does not admit `example.org` above it or `sports.example.org` beside it.

**A saved agent can still fail later.** A session checks the configuration again when it first initializes the tool. If an accepted setting has become invalid, the session emits `session.error` and goes `idle` without retrying. To recover, correct the setting with a session tools update, make the same change on the agent so that new sessions have it, and send a new `user.message`.